**`onComplete(Optional<Throwable> error)` in the Anthropic Java SDK**

`onComplete` belongs to `AsyncStreamResponse.Handler`, which can be passed to `subscribe` during asynchronous auto-pagination in the Anthropic Java SDK. Its `Optional<Throwable>` argument separates two outcomes: a present value means paging through the Claude API results failed, and an empty value means no items remain. The companion method `onNext` is handed each `MessageBatch`.

```java
CompletableFuture<BatchListPageAsync> pageFuture = client.async().messages().batches().list();

pageFuture.thenAccept(page -> page.autoPager().subscribe(new AsyncStreamResponse.Handler<>() {
    @Override
    public void onNext(MessageBatch batch) {
        IO.println(batch);
    }

    @Override
    public void onComplete(Optional<Throwable> error) {
        if (error.isPresent()) {
            throw new RuntimeException(error.get());
        } else {
            IO.println("No more!");
        }
    }
}));
```

The code is in JDK 25 style, where `IO.println` writes output.